**Claude's memory and project summaries**

Claude's memory and project summaries let users build context across conversations, so that context is not confined to one chat. They are available to people on paid Claude plans, namely Pro, Max, Ultra, Team and Enterprise. They differ from Claude's recall of earlier messages within a single chat, which all users have. Using memory and project summaries is among the recommended practices for making good use of Claude usage limits.